`whatsapp-commerce-journeys` is a skill in the WhatsApp Business Skills plugin by Automations.app, available through the Claude marketplace. It drafts ecommerce workflows for WhatsApp Business, and the listing describes those workflows as consent-aware. They address three situations: order updates, support, and post-purchase follow-up.